A contractor inherits a Mac video-calling app from another team. The written guidance she was handed comes from a Claude plugin, and she wants to know which release of Zoom's toolkit it was based on before she trusts it.

The partner-built Zoom plugin for Claude, kept in the anthropics/knowledge-work-plugins repository, answers this in its macOS Video SDK versioning and compatibility reference. Under the heading "Package evidence", the reference records the SDK package it examined and the version string found inside it:

- SDK package: `zoom-video-sdk-macos-2.5.0.zip`
- Internal version file: `v2.5.0 (75746)`

She can open the package her project uses and compare its file name and internal version file against those two values. If they match, her project and the reference concern the same release of the Zoom Video SDK for macOS.